# Writing the same text twice

Two habits of Claude Fable 5.1 spend output tokens on text that adds nothing new. One repeats content that already sits in a file, and the other repeats content that already appeared in the model's thinking.

The first habit shows up in file editing. Compared with Claude Fable 5, Claude Fable 5.1 more often replaces a whole text file when a small edit would do. The outcome is usually an identical file, produced with more tokens and more waiting. Short files and changes that cover most of a file are the exceptions, since a rewrite carries no such penalty there. Anthropic's remedy is this instruction, appended to the system prompt or the first user message:

```text
The number of tokens used to edit files is best minimized, all else being equal. Therefore, when it will not affect the end result, try to surgically edit a file rather than rewrite the entire thing.
```

With it, Claude Fable 5.1 handles small and medium changes as Claude Fable 5 does.

The second habit depends on the effort level. At `xhigh`, and more so at `max`, a request such as rewriting a long document in full might be drafted largely in thinking and then written out again as the reply. Starting at `high`, the recommended level, is the simplest fix, with a move upward reserved for measured gains in quality. For the higher levels Anthropic supplies a long-output note aimed at multi-section documents, large tables or datasets, and complete code files. Its central argument reads:

```text
Composing an entire output or deliverable in full as reasoning and then again as a reply would double the length of the turn without improving the result, so don't do that.
```

The note points reasoning at understanding the request, checking inputs, and settling structure and difficult decisions.